**Text before a `wait` call (async tools, Claude Messages API)**

The `wait` tool is part of async tools, which let an application answer a slow call with `status: "running"` and deliver the result later. Claude calls it when it has nothing else to do or say until a result arrives. A model such as `claude-opus-5-6` can write text ahead of that call, for example to say that tests are running. That text doesn't always reach the application as a `text` block, so code shouldn't assume the block is present.